Tired of approving history lookups, a backend developer named Ruslan is about to let Claude Code run anything starting with `git`. All he needs is for Claude to read commit history without asking.

Where the wildcard goes decides how much a Bash permission rule allows. Claude Code matches everything before the first `*` as written, so those words are what limit the rule. In `git log --oneline main`, `git` is the program and `log` is the subcommand, the word that determines what the program does. `Bash(git log *)` allows only `git log` commands, whereas `Bash(git *)` allows every git command.

Ruslan writes `Bash(git log *)`, with the `*` after the subcommand. Had he written an allow rule with a `*` ahead of the subcommand, such as `Bash(git * main)`, Claude Code would warn about it at startup.